**Q: What does a plain-text reply from an MCP tool look like? Full message, please.**

This is a complete response to a `tools/call` request under Model Context Protocol (MCP) version 2026-07-28, returning unstructured text from a weather tool:

```json
{
  "jsonrpc": "2.0",
  "id": "call-tool-example",
  "result": {
    "resultType": "complete",
    "content": [
      {
        "type": "text",
        "text": "Current weather in New York:\nTemperature: 72°F\nConditions: Partly cloudy"
      }
    ],
    "isError": false
  }
}
```

The `id`, `"call-tool-example"`, matches the `id` of the request being answered. Inside `result`, `resultType` is `"complete"`, and `content` holds a single block of type `"text"` with the weather report. `isError: false` marks the call as successful, and no `structuredContent` field is present.